Four things can happen to the local user's audio in a Zoom Video SDK for Web session: joining computer or phone audio, leaving audio, being muted and being unmuted. They map to the `action` values `join`, `leave`, `muted` and `unmuted`. The payload may also include a `type` of `'computer'` or `'phone'` and a `source` typed as `MutedSource` or `LeaveAudioSource`. All of this is delivered by `current-audio-change`.

```typescript
client.on('current-audio-change', (payload: {
  action: 'join' | 'leave' | 'muted' | 'unmuted';
  type?: 'computer' | 'phone';
  source?: MutedSource | LeaveAudioSource;
}) => {});
```